The keyless Console sign-in in Claude Code lets a developer sign in to a Claude Console account without creating an API key. It requires Claude Code v2.1.242 or later, and it works even when the organization doesn't let developers create API keys. Unset the `ANTHROPIC_API_KEY` environment variable first. Then choose the Anthropic Console account at the `/login` prompt, and Claude Code asks how you want to sign in. The option is unavailable in some setups, such as running against a cloud provider, and an organization can turn off sign-ins without an API key.